`sub` and `email` are the two claims in a Google identity token that identify the Google service account. `sub` is the account's opaque numeric unique ID, and `email` is its human-readable address, such as `inference-worker@my-project.iam.gserviceaccount.com`. In Workload Identity Federation (WIF) to the Claude API, the federation rule, which matches incoming tokens and targets an Anthropic service account, should match on both claims.